**Q: I finished a document with Claude and now need slides on the same material. Start over in a new chat?**

Stay in the same conversation. Claude Design (visual work), Claude Slides (presentations) and Claude Docs (living rich-text documents) work together in one conversation, so you can ask for one deliverable from another. Say "turn this doc into a deck," and later "make a one-pager from this deck."

These three are paid-plan features, and your plan must have the design, deck and doc experiences turned on. On Team and Enterprise plans, your admin must have turned them on too, so check with them if the options aren't available to you.